A lab supervisor has planned a research technician's first morning in detail but has nothing for the days after it. What should fill the rest of that week?

Anthropic's HR plugin (anthropics/knowledge-work-plugins) answers this through its `/onboarding` skill, whose output template includes a six-item Week 1 checklist:

```markdown
### Week 1
- [ ] Complete required compliance training
- [ ] Read key documentation: [list for role]
- [ ] 1:1 with each team member
- [ ] Shadow key meetings
- [ ] First small task or project assigned
- [ ] End-of-week check-in with manager
```

The documentation item carries a placeholder for a reading list suited to the role. Under this plan the technician finishes required training, reads the key documents, meets every teammate one-on-one, sits in on important meetings and receives a first small task or project. The week closes with a check-in with the supervisor as manager.